# Worked example: labeling a queued work item on Google Cloud

A team uses Claude Models on Google Cloud (Anthropic managed) with a self-hosted environment. A session has just been created, so a work item was queued for it. The same happens when a long-dormant session receives new messages. The environment worker polls for such work to execute in a self-hosted sandbox, and the team wants to attach a metadata key to the item.

The beta Update Work Item endpoint does this. On this platform, the request goes to `claude.googleapis.com`, and a gcloud access token serves as the bearer credential:

```bash
curl https://claude.googleapis.com/v1/projects/$ANTHROPIC_GOOGLE_CLOUD_PROJECT/locations/global/workspaces/$ANTHROPIC_GOOGLE_CLOUD_WORKSPACE_ID/invoke/v1/environments/$ENVIRONMENT_ID/work/$WORK_ID \
    -H 'Content-Type: application/json' \
    -H 'anthropic-version: 2026-10-21' \
    -H 'anthropic-beta: managed-agents-2026-04-01' \
    -H "Authorization: Bearer $(gcloud auth application-default print-access-token)" \
    -d '{
          "metadata": {
            "foo": "string"
          }
        }'
```

Since `foo` is set to a string, it is upserted into the item's metadata.

The response is a `BetaSelfHostedWork` object. In an example response, `type` is "work", `state` is "queued", and `data` holds an `id` and the `type` "session". The object also includes `id`, `environment_id`, `metadata` and `secret`, plus `created_at`, `acknowledged_at`, `started_at`, `latest_heartbeat_at`, `stop_requested_at` and `stopped_at`.

Suppose the team had chosen a reserved key, sent too many keys, or used a key or value that is too long. The call would then fail with HTTP status 400 and `invalid_metadata` in `error.details.error_code`, and the message would name each problem to fix.